**Design note: sizing a document-review job on self-hosted Claude Managed Agents**

**Background.** We obtained self-hosted Claude Managed Agents by asking our Anthropic account team for access. The job is a review of several hundred documents. Dynamic workflows, in beta, suit it: the agent writes a script that starts many agents, possibly one for each document, and merges their findings, while our server executes the script in the background as a workflow run.

**Keeping the default.** Workflows are on by default. Our organization accepts agent-written code running outside a sandbox, so they stay on. Our reason for adjusting them is cost, namely limiting what one task spends on model requests.

**Access.** The reviewing agents are threads of the session that started the run. Each agent that the script defines gets the session agent's tools, credentials, and permission policies, so we configure those on the session's agent with all the reviewers in mind.

**Spending.** The session carries a budget, but we don't treat it as an exact ceiling. When it's reached, each active agent still finishes the model request it is on, and a small budget can be exceeded several times over. We lower three values in the settings file and apply the change:

- `workflows.max_live_threads_per_run` limits how many agents of each new run work simultaneously.
- `workflows.max_live_threads` limits the same thing across all runs of a session.
- `workflows.max_agents_per_run` limits how many agents each new run can start.

The first two shrink the overrun. The third shrinks the run, so we leave it high enough for one agent per document.